**I'm a developer joining a team that uses Claude Models on Google Cloud (Anthropic managed). A teammate said I need a "workspace ID". Where does that come from?**

It comes from the Claude Console, Anthropic's web console at `platform.claude.com`. Everyone who calls Claude Models on Google Cloud (Anthropic managed) needs the workspace ID, so your teammate is right.

You may not be able to look it up yourself. Of the three predefined IAM roles, only `roles/claude.admin` on the project opens the Claude Console, so holding just `roles/claude.user` lets you send messages but doesn't get you in. The expected path is that whoever sets up the account finds the workspace ID in the Claude Console, copies it, and passes it on to developers. Ask that person for it.